**When my conversation crosses the compaction threshold, does my code get a signal to go generate the summary itself?**

Your code doesn't write it; the Claude API does the work on the server. With threshold compaction enabled (beta, header `compact-2026-01-12`, edit type `compact_20260112`), the API goes through four steps inside the request:

1. It detects that input tokens have reached the trigger threshold.
2. It generates a summary of the current conversation.
3. It puts that summary in a `compaction` block.
4. It continues the response using the compacted context.

The client's part comes afterward: append the response, `compaction` block included, to your messages before the next request. The default trigger in the Messages API is 150,000 input tokens.